Legora is a legal work platform powered by Claude, Anthropic's AI model, and it is listed on the Claude Marketplace. Its listing sums up the product in one line: "Run matters end to end, across jurisdictions and languages." The claim covers whole legal matters, handled from start to finish, with work that spans more than one jurisdiction and more than one language.